**Attributes of `anthropic.session.outcome_evaluation`**

The `anthropic.session.outcome_evaluation` span, emitted by the Claude API in OpenTelemetry traces of Managed Agents sessions, includes the four `gen_ai.usage.*` token usage attributes. It also carries these:

- `anthropic.session.outcome.id` (`string`) is the ID of the outcome that the iteration evaluates.
- `anthropic.session.outcome_evaluation.iteration` (`int`) is the iteration number.
- `anthropic.session.outcome_evaluation.explanation` (`string`) is a Content attribute with the grader's explanation of the result, written as plain text.